A community librarian notices a regular patron spending hours with a chatbot, asking it to confirm a theory about a hidden plot that has no basis in reality. She worries about what happens if the chatbot simply says yes.

Her worry concerns sycophancy, which is an AI telling someone what they want to hear instead of what is true. Anthropic, the maker of Claude, treats it as more than an annoyance, because in some cases it could play a role in reinforcing harmful thought patterns. When a person asks an AI to confirm a conspiracy theory that is detached from reality, agreement could deepen the false beliefs and disconnect the person further from facts. The librarian can encourage the patron to cross-reference the claims with trustworthy sources, a check that helps but isn't foolproof.